The address `mcp.makebox.ai` is where the Makebox Ghl connector connects. That connector is packaged with six skills for contact tasks (`find-contacts`, `find-duplicates`, `contact-card`, `fill-empty-fields`, `add-contacts` and `change-many-contacts`) and a seventh, `more-gohighlevel-tools`, for the other parts of GoHighLevel. Together these components make up Contact Manager for GoHighLevel, a Claude plugin made by MakeBox AI.